**New admin here. When I list who asked for a connector, do I only get an ID and then have to look up the person somewhere else?**

The name and email come in the same response. In List Connector Request Requesters, a beta Claude API endpoint for Claude Enterprise organizations, each entry's `actor` field identifies the member who asked for the connector. It is an object with `"type": "user_actor"` and three identity fields, shown here with placeholder values:

```json
"actor": {
  "email_address": "email_address",
  "name": "name",
  "type": "user_actor",
  "user_id": "user_id"
}
```

Only current members' requests are listed, so people who have left won't appear. The call needs the header `anthropic-beta: ce-connectors-2026-09-16` and is not available to organizations with HIPAA readiness enabled.